Keeping a Claude workspace both tidy and secure involves a recurring habit: look over the external connections from time to time and delete the ones that have fallen out of use. A connection added for a project that has since finished is a typical candidate for removal. This upkeep applies to Custom Connectors, the links through which Claude reaches remote MCP servers, meaning internet-hosted servers built on the Model Context Protocol.